# Four wrong turns with Managed Agents skills, and the corrections

Skills give an agent in Claude Managed Agents (beta, header `managed-agents-2026-04-01`) reusable, file-based expertise. These are assumptions worth dropping early.

**Wrong turn: sending the bundle through the Files API.** A custom skill is a directory with `SKILL.md` plus supporting files, and it uploads directly to the Skills API through Create Skill. A zip archive and individual files are both accepted. In the Python SDK, a helper supplies the directory:

```python
from anthropic.lib import files_from_dir

skill = client.skills.create(files=files_from_dir("example_skill"))
print(skill.id, skill.latest_version_id)
```

Here `client` is an `anthropic.Anthropic()` instance. Amazon Bedrock differs: skills there come from folders, without the Skills API.

**Wrong turn: trying to create the PDF skill.** Anthropic's pre-built skills already exist in every workspace. Reference them by short name with `type` set to `anthropic`: `pptx` for PowerPoint, `xlsx` for Excel, `docx` for Word, and `pdf` for PDF.

```python
{"type": "anthropic", "skill_id": "pdf"}
```

**Wrong turn: treating an entry without `version` as frozen.** The entry above resolves to `latest`, the default when the field is omitted. Holding a skill steady requires setting `version` to a specific version, and that works for Anthropic skills as well as custom ones.

**Wrong turn: carrying Python spellings into another SDK.** Python writes the three entry fields as `type`, `skill_id`, and the optional `version`. C# and Go write `Type`, `SkillID`, and `Version`. Java spells the identifier `skillId`, and PHP spells it `skillID`.